**`claude auto-mode defaults`**

This command prints, as JSON, the rule lists built into Claude Code for auto mode, the permission mode in which a classifier model reviews Claude's actions rather than prompting you:

```bash
claude auto-mode defaults
```

When routine actions end up blocked, the remedy is a setting rather than this command. An administrator can add trusted repos, buckets, and services through `autoMode.environment`.